**Q: So with the gateway in Docker, I just stick `scripts/ops` in front of every single `make` command in the openshell-policy quickstart, right?**

Not every one. With the containerized NVIDIA OpenShell gateway, the openshell-policy quickstart in Anthropic's claude-quickstarts repository has you prefix `make` targets with `scripts/ops`, which runs them in the ops container beside the gateway. Five targets are exceptions and run on the machine itself: `make dev`, `make apply`, `make image`, `make pki` and `make gateway-up`. The two lines below show the difference:

```sh
scripts/ops make test
make apply && make image
```

The first line runs in the ops container. The second runs directly on your machine, because both of its targets are on the list of exceptions.